Ticket questions reach a theater's box-office bot in waves, with quiet stretches in between. The developer wonders whether paying extra to keep the seating and pricing guide stored longer will save money.

Prompt caching on the Claude API offers a 1-hour lifetime, set with `"cache_control": {"type": "ephemeral", "ttl": "1h"}`, which keeps an entry alive across the gaps in bursty traffic. Its write costs 2× base input, compared with 1.25× for the default 5-minute entry, so more reads are needed to recover the cost.

On a model whose cache reads cost roughly 0.1× base input:

- 5-minute entry: two requests cost 1.25× + 0.1× = 1.35×, against 2× uncached.
- 1-hour entry: three requests cost 2× + 0.2× = 2.2×, against 3× uncached.

The bot therefore needs at least three requests per 1-hour entry. Read prices differ by model, and cheaper reads move these break-evens proportionally.